A synthetic biologist loves an idea that needs four separate long shots to come through. He has tried rearranging the plan, the long shots remain, and he is about to commit several years to it.

The risk assessment skill in Anthropic's Bio-Research plugin allows for a blunt conclusion. Under Option C of its revised project plan, Pick a Different Project, it holds that sometimes the honest answer is: "This has too many miracles." It adds that this is valuable to know before investing years.

The skill gives him a way to check. Each assumption gets a risk score from 1 (very likely) to 5 (very unlikely), and more than 2-3 assumptions at level 4-5 raise the red flag called "The Multiple Miracles". The skill says a project that requires multiple miracles to succeed should be avoided or refined. With four such assumptions left after refining, his project points toward Option C.